The identifiers `prefix_mismatch_behavior` and `input_transformations` come up whenever the preserved-thinking prefix check on the Claude API is discussed. That check recomputes, from the request, the record of system prompt, tools and earlier messages held in a `thinking` block's `signature`, and requires a match. Anthropic documents its result model by model, so look up the specific model in use, for example Claude Fable 5.2 or Claude Haiku 5.5, before assuming what a mismatch will do.